**Two odd rows and a missing project**

A university department's budget officer opens the Spend by tag report in Claude Enterprise (Organization settings > Spend > Usage > Spend by tag). She sees a row called "No tag," can't find a project created last week, and notices yesterday's work sitting under an old code.

Each has an explanation. When the report is grouped by a tag, the reporting category such as `cost_code`, spend with no value appears as "No tag." When it's grouped by project, spend outside any project appears as "Not in a project." A project shows up only after it has been used in the dates selected, so an idle project is absent. Recent usage can appear under the previous tag or under none, and this is usually corrected within a few days, so she should check again later.